**Upper bound on `default_jwt_svid_ttl`**

`default_jwt_svid_ttl` sets how long SPIRE Server's JWT-SVIDs (signed workload JWTs) last by default:

```text
default_jwt_svid_ttl = "5m"
```

For Workload Identity Federation with the Claude API, the value may not exceed the federation issuer's configured maximum lifetime, which defaults to 1 hour. The same ceiling applies to an override on an individual registration entry. Anthropic's token-exchange endpoint rejects identity tokens that go over it, and the check is not limited to SPIRE: it covers every SPIFFE implementation.